**Choosing between the 5-minute and 1-hour prompt cache for batched Claude requests: which one, and why?**

With the Message Batches API, the 1-hour cache is typically the better choice, and it can improve your cache hits. The reason is timing. Batch requests commonly take between 5 minutes and 1 hour to complete, which runs past the default 5-minute lifetime (TTL) of a cache entry.

Writes cost more at the longer lifetime: a 1-hour cache write is 2x the base input token price, while a 5-minute write is 25 percent above base. The most cost-effective pattern is to send a one-request batch that writes the shared prefix to the 1-hour cache, then submit the rest once it completes. Hits in batches are best-effort under either lifetime.